Eddie AI is a video editing plugin listed in the Claude marketplace. Its listing says that it turns hours of interview footage into a cut that can be finished in Premiere Pro, DaVinci Resolve or Final Cut Pro (FCP). The listing's headline states the same aim more broadly: "Turn hours of footage into a story you can share." In this arrangement Claude reads the transcripts and checks the shots, while Eddie builds the edit.